The inventory-planner skill, part of Anthropic's Small Business plugin, singles out units on order as a missing field "worth chasing." Claude is told to ask for it, because the figure is what prevents double-ordering and its absence causes real over-buying. Lead time, the wait between ordering and delivery, shows whether there is still time to order; when it is missing, the skill asks once per vendor and remembers the answer.